# Decision guide: certificates for a Claude Enterprise MCP tunnel on Kubernetes

The proxy in the MCP tunnel stack, `mcp-proxy`, must have a server certificate issued by a certificate authority (CA) that the tunnel trusts. There are three ways to provide it. Work through the questions in order and stop at the first option that fits.

**1. Must the CA key stay out of the deployment?** Choose **Your own server certificate**. You create a dedicated CA, and issuing and renewing the certificate is your job. This option is also mandatory if you deploy with `kubectl apply` or Kustomize.

**2. Is the deployment unable to have a setup token or access to `api.anthropic.com`?** Choose **Your own CA**. You create the CA, and its key lives in the deployment.

**3. Neither applies?** Choose **Setup token**. The stack's setup component creates the CA and the server certificate, then adds the CA to the tunnel through the tunnel certificate API, which is in beta. The CA key is in the deployment.

One topology rule narrows the list: when several clusters share a single CA, only the first two options are available.

## What to tell the Owner

An Owner in claude.ai needs to know whether to create a setup token. The first two options count as using your own certificates, and for them the Owner skips that step. For the third, the Owner creates the token under **Setup tokens** on the tunnel's page. Whoever holds it can add or revoke a CA on the tunnel. It appears only once, and it lasts 1 day unless the Owner selects 7 days under **Expires in**.